# CloudFormation and Terraform side by side: failed EFS bucket deploys

The **Connect storage** dialog in the Claude Console supplies the setup file and commands for customer-owned storage on Amazon S3, part of Enterprise Frontier Safeguards (EFS, beta). The two deployment tools fail in different ways. Below, a storage destination is the bucket's entry under **Storage destinations** in the Claude Console.

| Situation | CloudFormation | Terraform |
| --- | --- | --- |
| Bucket name is taken | Delete the failed stack and the storage destination, then connect a new destination with another name | When another AWS account has the name, nothing is created and a rerun doesn't help. Delete the destination, connect a new one with another name, and apply with its commands |
| Finding or clearing another failure | Read the stack's **Events** tab, or run the two read-only commands shown below the deploy command in **Create in AWS** | If the first apply failed partway, run the same apply again to create what's missing |

**Specific to CloudFormation.** A deploy that stops at once with an `Fn::Select` error means that the stack's name and `RoleDigest` don't match. Nothing was changed, so run the dialog's command exactly as shown. If the command was updating a stack with another name, leave that stack as it is and contact your Anthropic account team.

**Specific to Terraform.** The existing bucket may be your own, left in your AWS account by an earlier apply. In that case keep the name, and either restore the folder's state or run `terraform import`.

**Gathering evidence.** When a CloudFormation failure remains unexplained, send all of the output to your Anthropic account team. Leave `--debug` off every command, since debug output can include your AWS session token.